The Qlane connector, which runs an app and tests it in a real browser, lists a group of tools in the Claude marketplace that concern projects, repositories and environments. The project tools are `create_project`, `get_project`, `list_projects` and `resolve_project`. Repositories are covered by `list_source_repositories`. The remaining tools in the group are `create_environment`, `get_environment`, `list_environments`, `get_boot_check`, `request_environment_variables` and `request_test_credentials`.